`profiles.<name>.outside_routes: true` is the setting in the openshell-policy quickstart of anthropics/claude-quickstarts that accepts agents with `web_fetch`, `web_search` or MCP servers. Those run on Anthropic's side, outside any sandbox policy, so the setting also accepts a way out that the ceiling, the signed limit on the agent's network access, does not govern. Without it, the dispatcher reads the agent as the session resolved it, overrides included, and refuses the session if any of them is on. The setup instructions are to turn both tools off and give the agent no MCP servers.